Claude Sonnet 5.5, according to Anthropic, is faster and cheaper than Claude Opus 5.5 on well-scoped tasks that come with a clear brief. Examples Anthropic gives are turning finished notes into a polished document and building a deck from a slide template. The cost advantage narrows at higher effort settings, where Sonnet 5.5's cost per task gets close to that of Opus 5.5. Anthropic therefore suggests that anyone pushing Sonnet to Extra high or Max effort consider switching to Opus 5.5.